**Q: If Claude sees a smaller screenshot than the real browser window, how do clicks in the browser-use-demo end up in the right spot?**

The browser tool rescales them automatically. In the browser-use-demo from Anthropic's claude-quickstarts repository, the browser viewport is fixed at 1920x1080, a 16:9 aspect ratio. According to the demo's README, which lists the Claude 4.5 models `claude-sonnet-4-5-20250929`, `claude-opus-4-5-20251101` and `claude-haiku-4-5-20251001` as compatible, Claude processes 16:9 screenshots at 1456x819 pixels. The tool converts coordinates from that processed resolution, 1456x819, to the actual 1920x1080 viewport, so that clicks and other interactions happen at the correct locations. The code for this coordinate scaling is in `browser_use_demo/tools/coordinate_scaling.py`.